**Odd one: a Claude API response opens with a `web_fetch_tool_result`, yet it contains no matching `server_tool_use` block. Bug?**

That is expected after a turn that mixed a server tool (run by Anthropic) with a client tool (run by your code). The call block was in the previous response, where the fetch was deferred. Once your `tool_result` blocks arrive, the API attaches them to the assistant turn that is still open, runs the deferred server tool (or resumes paused code execution), and lets Claude continue.

For a server tool that Claude called directly, the new response begins with the result block, whose `tool_use_id` answers the earlier `server_tool_use` `id`. Newly generated content and a fresh `stop_reason` come after it.